Some Java applications only need Claude's tool calls carried out and answered, with no special handling of how each tool executes. Writing a loop that runs each requested tool and posts the results is unnecessary for them, since the Anthropic Java SDK can do that work through its tool runner. A manual tool-calling loop remains the approach for code that requires custom control over execution.